**Invoicing a department whose staff also use standalone chats**

Marketing runs campaigns in a claude.ai project but also drafts copy in ordinary chats, and finance wants one figure to charge back. Project tags alone would miss the chats. The Usage and Cost Analytics API can include that outside work when it carries chat and session tags, which members add to chats and to Claude Code and Cowork sessions. Finance can use this option only if the company is an eligible Claude Enterprise organization, because these reports are a beta limited to that group.